Hikers swipe left and right through their past trip-planning chats in a trail app. To make swiping back possible, the developer stores every screen of results already seen and guesses when the ends have been reached.

Session listing in Claude Managed Agents (beta) handles both directions. `GET /v1/sessions` has a single `page` parameter that accepts either of two cursors from a response. Passing `next_page` fetches the following page, and passing `prev_page` goes back one.

The cursors also mark the boundaries: `next_page` is `null` when no results remain, and `prev_page` is `null` on the first page, so the app can disable the matching swipe. Both cursors are opaque and should be sent back exactly as received. Each encodes the `order` of its request, and reusing it with a different `order` returns a 400 error.